**Q: Moving our Claude API calls to a cheaper tier. I assume the request body carries over unchanged, effort level and all?**

That assumption can break your requests. Before stepping down, confirm which parameters and effort levels the target tier supports. Check in particular the `thinking` configuration that your code sends today, because the target model may reject it.

Effort needs attention too. Both the default level and the supported range vary by model, so don't carry a hardcoded level across. Reset to the new tier's own default and sweep down from there against your eval. If the tier has no `effort` support, there is nothing to sweep: evaluate it at its single default only.